The team behind a coding tutor wants students to watch an agent work through a bug as it happens. Their prototype asks the server for updates on a timer, so the display moves in jumps. They also worry that an open connection would die during quiet stretches.

The streaming endpoint of Claude Managed Agents fits this case. It sends a session's events in real time as Server-Sent Events (SSE), where the server pushes messages over one open HTTP response:

```
GET /v1/sessions/{id}/events/stream
```

This connection is long-lived. During its life the server sends periodic heartbeats whose purpose is to keep it alive, which answers the worry about quiet stretches. The tutor's backend opens the stream for the student's session and passes events on to the page as they come in. In Python, the SDK method for this is `client.beta.sessions.events.stream()`.